**Streaming a thread versus streaming a session in the Claude API beta**

Two streaming paths in the Claude API beta follow different patterns. Events for a session are streamed from `GET /v1/sessions/{session_id}/events/stream`, but events for a single thread are streamed from `GET /v1/sessions/{session_id}/threads/{thread_id}/stream`, with no `events` segment before `stream`. The `events` segment does appear when a thread's events are listed: `GET /v1/sessions/{session_id}/threads/{thread_id}/events`. The thread-level operations carry the names Stream Session Thread Events and List Session Thread Events.